Kwame, who handles purchasing for a small engineering consultancy, has decided that a software vendor's limit on what it will pay for damages is too low. He needs a counterproposal.

The contract-review skill in Anthropic's Small Business plugin addresses this in its SaaS example, where the vendor capped liability at three months of fees. The example recommends asking for a cap at 12 months of fees paid, or a fixed floor of USD 50,000 for data security incidents. Its suggested language combines the two:

> "Vendor's total liability shall not exceed the greater of (a) fees paid in the twelve (12) months preceding the claim or (b) USD 50,000 for claims arising from data security incidents."

In the example, twelve months of fees is only USD 2,400, so the floor is the larger figure for security incidents. The example advises consulting an attorney for binding decisions.